A newly hired recruiter is visiting her company's other office for the first time. She doesn't know when the building opens, whether it shuts for an upcoming holiday, or how to track down a meeting area that a coworker mentioned by name.

Her employer uses the Robin workplace platform, and the Robin (Workplace) integration lets Claude look up this kind of information. It covers office locations, floors, building hours and closed days. She can ask in plain language for the building's hours and whether the date of her visit is a closed day.

The integration can also find people, desks or spaces by name, so she can give Claude the name of the space or of the coworker. The tools listed for the integration include `graphql-mcp-server-get-building-hours`, `graphql-mcp-server-find-people` and `graphql-mcp-server-find-desks`.